In 2017, for the first time in U.S. history, women owned 51% of the country's assets, and the $53 trillion wealth transfer from boomers to Gen X and millennials is putting more under women's control, according to Bulbul Gupta of Pacific Community Ventures in June 2026. She raised these figures while explaining a campaign's goal: prompting people who never saw themselves as investors, especially women, to reimagine the world if they used their existing economic power. Janine, who Gupta said runs the national network Invest for Better, founded the organization behind that campaign, Sheconomy.